**We run Claude Platform on AWS. I figured deleting an external key config would be the usual api.anthropic.com call with a Bearer token. Is it?**

No, the host and the authentication both differ. On Claude Platform on AWS, you call Delete External Key at a regional host, sign the request with AWS SigV4, and send an `anthropic-workspace-id` header:

```bash
curl https://aws-external-anthropic.$AWS_REGION.api.aws/v1/organizations/external_keys/$EXTERNAL_KEY_ID \
    -X DELETE \
    -H 'anthropic-version: 2026-10-21' \
    --aws-sigv4 "aws:amz:$AWS_REGION:aws-external-anthropic" \
    --user "$AWS_ACCESS_KEY_ID:$AWS_SECRET_ACCESS_KEY" \
    -H "x-amz-security-token: $AWS_SESSION_TOKEN" \
    -H "anthropic-workspace-id: $ANTHROPIC_AWS_WORKSPACE_ID"
```

The region appears twice, in the hostname and in the `--aws-sigv4` value. Your access key ID and secret go in `--user`, and the session token goes in `x-amz-security-token`. Deletion is rejected while any workspace still references the config.